**Worked Example: Disease and Organ Function Criteria for a Cancer Drug Trial**

Suppose a researcher uses the clinical-trial-protocol skill from Anthropic's anthropics/healthcare repository to draft a protocol for a cancer drug, and some candidates may have liver metastases. The skill's Step 2 instructions shape the inclusion criteria in Section 5.1 as follows.

First come 2-3 diagnostic criteria. Claude must state the means of confirmation, choosing among histological, imaging or clinical criteria, and must name the staging system. It then sets the required stage or severity, specifies measurable disease if that applies, and includes disease duration only if relevant.

Organ function takes a single criterion, which can list values directly or refer to a table. If the requirements are complex, the criterion reads "Adequate organ function as defined in Table X" and Claude generates the 15-parameter "Laboratory Values for Inclusion" table. Blood counts must show an absolute neutrophil count (ANC) ≥1.5 × 10^9/L, platelets ≥100 × 10^9/L and hemoglobin ≥9 g/dL. Kidney function is met by creatinine clearance ≥50 mL/min (Cockcroft-Gault) or by serum creatinine ≤1.5 × ULN, the upper limit of normal. Coagulation requires INR ≤1.5 and aPTT ≤1.5 × ULN, and total bilirubin must be ≤1.5 × ULN. Other organ-specific parameters are added as relevant.

Liver metastases change one row. The AST/ALT limit is ≤2.5 × ULN, or ≤5 × ULN if liver metastases are present. A candidate with AST at 4 × ULN would therefore meet that value with liver metastases and miss it without them.

Last, Claude adds criteria specific to the disease or intervention. From the skill's examples, this trial might use measurable disease per RECIST (tumor response criteria) and no active central nervous system (CNS) metastases. The skill's other examples are specific symptom severity and candidacy for a specific procedure. The result is a preliminary draft without FDA or IRB approval.